`inference.list_models` (`CMA_INFERENCE__LIST_MODELS`) determines whether a self-hosted Claude Managed Agents server reads the lists of Claude models that Amazon Bedrock keeps. It defaults to `true` and applies only when `inference.provider` is `bedrock`. Reading those lists is what allows agents to use a model that came out later than the server's own release.